A content marketer who has never written a line of code opens an AI coding tool and has no idea what to type first. Adam Ward, on Anthropic's marketing team, says fellow marketers often ask him how to get started with AI, and his answer is that you don't need to code, you need to explain. His approach, especially with Claude Code, is to open with a prompt telling Claude three things: he is not technical, he has a specific challenge, and Claude should treat him as a product manager who deeply understands the business problem and work with him step by step. Because he thinks out loud, Ward often records himself explaining the problem and gives Claude the transcript. His reason is that Claude then has all the business context. He described this method in an article dated August 24, 2026.